**I need the identifiers for the API-side context editing strategies. Do they share one configuration?**

There are two, and they are configured independently. `clear_tool_uses_20250919` is tool result clearing, and `clear_thinking_20251015` is thinking block clearing. Both run server-side in the Claude API, before the prompt reaches Claude, and both belong to the context editing beta, enabled with the header `context-management-2025-06-27`. Since each has its own configuration, you can tune tool result clearing without touching how thinking is handled, and the reverse. In a Python SDK call to `client.beta.messages.create`, these arguments enable tool result clearing alone, with default options:

```python
betas=["context-management-2025-06-27"],
context_management={"edits": [{"type": "clear_tool_uses_20250919"}]},
```